**I'd like a progress indicator while marketplace plugins install, before my agent takes its first turn. Is there an event for that?**

There is. When `CLAUDE_CODE_SYNC_PLUGIN_INSTALL` is set, the TypeScript Agent SDK emits `SDKPluginInstallMessage` (`type: "system"`, `subtype: "plugin_install"`) so your application can follow marketplace plugin installation ahead of the first turn.

Its `status` field has four values with two different scopes. `started` and `completed` mark the beginning and end of the whole install, which makes them the points to show and hide your indicator. `installed` and `failed` each report on a single marketplace and include `name`. The type also declares an optional `error` string.